**Testing a backup on Docker Compose**

*How do I test a self-hosted Claude Managed Agents backup on Docker Compose? Do I shut the stack down first, and should I fill in my Postgres user and database name in the command?*

No to both. Keep the stack running, go to its Compose directory, and run:

```bash
docker compose exec -T postgres sh -c 'psql -U "$POSTGRES_USER" -d postgres \
    -c "DROP DATABASE IF EXISTS ${POSTGRES_DB}_restored" -c "CREATE DATABASE ${POSTGRES_DB}_restored"' \
  && age -d -i cma-backup.agekey cma_server-<old-version>.dump.age \
  | docker compose exec -T postgres sh -c 'pg_restore -U "$POSTGRES_USER" -d "${POSTGRES_DB}_restored" --no-owner --exit-on-error'
```

This creates a second database ending in `_restored`, decrypts the backup with `age`, and loads it there. The container sets `$POSTGRES_USER` and `$POSTGRES_DB`, so leave them exactly as written. What you do replace are `cma-backup.agekey` and `cma_server-<old-version>.dump.age`, with the paths of your backup key and backup.